Claude's web fetch tool caches results, so by default the content it returns might not match the latest version at a URL. Getting a fresh copy means telling the tool to skip its cache, which is possible from tool version `web_fetch_20260309` onward (not on Azure-hosted Microsoft Foundry deployments, which offer only `web_fetch_20250910`). The switch is `use_cache`: it is `true` unless changed, and `false` forces the fresh fetch, as in `{"type": "web_fetch_20260309", "name": "web_fetch", "use_cache": false}`. Version `web_fetch_20260318` accepts it as well.